**Reading `Requires ... installed ...` in `claude plugin list`**

In Claude Code, `claude plugin list` can show a line like this one for a plugin that depends on another plugin:

```text
Requires "secrets-vault@your-marketplace" ~2.1.0, installed 3.0.0
```

It means the installed dependency is outside the declared version range, so the dependent plugin stays disabled. One cause is a dependency that the marketplace references by a relative path and that has no git tag satisfying the constraint. The install then takes the marketplace's current copy, here `3.0.0`, and Claude Code checks the constraint when the plugin loads.